**Spot the pause, decide, reply**

Handling a held tool call in Claude Managed Agents takes three moves in Python. The pause is recognized by an event type of `agent.tool_use` or `agent.mcp_tool_use` combined with `event.evaluated_permission == "ask"`. The decision comes from your own `approve()`, which asks a person or applies a rule; with nobody watching the run, the answer should be a denial. The reply goes out through the beta SDK method `client.beta.sessions.events.send` as a `user.tool_confirmation` event.

```python
def answer_pause(event):
    confirmation = {
        "type": "user.tool_confirmation",
        "tool_use_id": event.id,
        "result": "allow" if approve(event) else "deny",
    }
    client.beta.sessions.events.send(session_id=session.id, events=[confirmation])
```